Verdict expiry is the rule that pass/fail results for cheaper cells stop being valid once the prompt changes. A cell is one pairing of a Claude model tier with an effort level in an eval-driven cost-reduction search. Prompt cleanup can make a cell that failed earlier viable. In one measured migration, the mid tier's low-effort cell scored 0.64 under the dated prompt and 0.98 after a transcript-driven cleanup on the frozen model, meaning the model already fixed for prompt tuning.